Curiosity about untested configurations can linger after an eval-driven search for a cheaper Claude setup has settled on its incumbent. The procedure allows one outlet for it. A team should not keep running extra model and effort combinations once the model×effort walk has met its stopping condition. Spending on information beyond the walk goes through a cell declared for that purpose, known as the quality-reference cell.